A trademark attorney has just installed a new set of AI tools for her IP work and faces a list of commands. She wants to know which one to run first. In the ip-legal plugin (the IP Counsel plugin) from Anthropic's GitHub repository anthropics/claude-for-legal, the starting point is the cold-start-interview skill. It interviews the lawyer to learn her IP practice and writes her practice profile, a document describing how her practice works. The skill's description is explicit about order: "This is the ONLY skill that should run on a fresh install." The order matters because every other skill in the plugin reads the practice profile before it does anything. On first install, while the profile is missing or still contains placeholders, she runs:

```
/ip-legal:cold-start-interview
```